The deletion-or-return item in the DPA checklist of Anthropic's compliance-check skill (legal plugin) checks what a Data Processing Agreement says happens on termination. The processor should delete or return all personal data, at the controller's choice, and delete existing copies unless legal retention is required. When an agreement specifies no deletion timeline, the skill names the risk as data being retained indefinitely, and its standard position is to require deletion within 30-90 days of termination. The skill assists legal workflows but does not provide legal advice.